After a few rounds of tweaking, Ravi's law firm spend review finally comes out right. He keeps the long prompt in a notes file and re-pastes it, along with reminders about how big an overage must be to matter.

In Claude Cowork he can turn that work into his own skill, which then runs with his guidelines and format. Once the prompt produces the review he wants, he tells Claude his variance thresholds and his talking-point format, then sends:

```
Make what we've done in this task so far into a skill called /counsel-spend-review.
```

It takes a few minutes of conversation. Afterward Ravi should review the skill, and save it if Claude hasn't already done so.